**Q: Where do I say which of an MCP server's tools Claude may use? I'm on `mcp-client-2025-11-20` and can't see a spot for it in the server entry.**

Look in the request's `tools` array. In the `mcp-client-2025-11-20` version of Claude's MCP connector (beta), tool configuration lives in MCPToolset objects, not in the Model Context Protocol (MCP) server definition. The pattern supports allowlisting, denylisting and per-tool configuration. This allowlist switches tools off by default and enables one:

```json
{
  "type": "mcp_toolset",
  "mcp_server_name": "example-mcp",
  "default_config": {"enabled": false},
  "configs": {"tool1": {"enabled": true}}
}
```

`mcp_server_name` matches the server's `name` in `mcp_servers`. A toolset with neither `default_config` nor `configs` leaves all tools enabled. Configuration inside the server entry belonged to the deprecated `mcp-client-2025-04-04` version.